**Q: One of our skills scores poorly on the eval, and a couple of tool descriptions could be better too. Does the single-agent-loop-kit suggest a way to iterate on them?**

It does. The upkeep step of Anthropic's single-agent-loop-kit names this command for tuning:

```
/claude-api hillclimb
```

The command iterates on a skill or a tool description against the eval. The kit adds one piece of advice, which is to give it one target at a time. In your case that means a run for the weak skill, and then separate runs for each tool description, instead of handing over all of them together. Tuning of this kind comes ahead of trimming cost in the kit's order.